**Who stores the conversation when I use the Claude Messages API?**

*New to this. After a few back-and-forth turns, does Anthropic's server remember the chat, or is that my job?*

By default it's your job. The Messages API is stateless unless you opt into something else, so your application holds the history and sends all of it in `messages` with each request. A second turn in the Python SDK carries the first exchange along:

```python
message = anthropic.Anthropic().messages.create(
    model="claude-opus-5-6",
    max_tokens=1024,
    messages=[
        {"role": "user", "content": "Hello, Claude"},
        {"role": "assistant", "content": "Hello!"},
        {"role": "user", "content": "Can you describe LLMs to me?"},
    ],
)
```

Message threads, a beta feature, can keep the conversation on the API side, but your application still keeps the whole conversation in that case too.